The totalVI CITE-seq workflow in the scvi-tools skill of Anthropic's Bio-Research plugin lists five Python packages as prerequisites: `scvi`, `scanpy`, `mudata`, `numpy` and `pandas`. CITE-seq data holds RNA and surface protein measurements, and totalVI models them jointly. The workflow imports `scanpy` as `sc` and `mudata` as `md`, then prints the installed scvi-tools version.

```python
import scvi
import scanpy as sc
import mudata as md
import numpy as np
import pandas as pd

print(f"scvi-tools version: {scvi.__version__}")
```